**I assumed `sandbox_egress_restricted` would show up inside the validation report with a 200, like the plugin errors do. Is that right?**

No. On Validate Plugin Marketplace Archive (`POST /v1/organizations/plugin_marketplaces/validate_archive`), `sandbox_egress_restricted` is an error response with HTTP status 403. You read it from `error.details.error_code` in the body, not from report fields such as `plugin_errors` or `manifest_error_code`. It is one of two codes specific to this endpoint; the other is `unsupported_charset`, which uses HTTP 400. The endpoint, which checks whether a zipped plugin marketplace would synchronize into claude.ai, belongs to the Plugins API. That API serves Claude Enterprise organizations only and excludes those with HIPAA readiness enabled.